The single-cell-rna-qc skill in Anthropic's bio-research plugin sets outlier bounds as a number of Median Absolute Deviations (MADs) around the median, and its scverse quality control guidelines explain when to raise that number. Higher MADs make filtering more permissive. The guidelines suggest considering this when studying rare cell populations, when the dataset has high technical quality, or when cell types naturally have extreme values. Their example of the last case is neurons with a high mitochondrial percentage (MT%).